A laundry-pickup scheduling agent often checks driver availability and prices in the course of one reply. Its developer's logger tucks those calls into a list inside the assistant's message, and he expects the report builder to unpack them.

The built-in adapter of Claude Platform's hillclimb report tooling reads `traces/<id>.json` directly as a `Turn[]` list, meaning a flat array of transcript steps. Each tool call therefore needs its own `{role: "tool_call", name, content}` entry, and each result its own `{role: "tool_result", content}` entry. Two lookups produce four entries:

```json
[
  { "role": "user", "content": "Pick up two bags on Friday?" },
  { "role": "tool_call", "name": "check_drivers", "content": "{\"day\": \"Friday\"}" },
  { "role": "tool_result", "content": "{\"free\": 2}" },
  { "role": "tool_call", "name": "get_price", "content": "{\"bags\": 2}" },
  { "role": "tool_result", "content": "{\"total\": 18}" },
  { "role": "assistant", "content": "Friday is available." }
]
```

He changes the logger to emit entries in the order they happened, since arrays preserve order.